**My team just inherited an MCP tunnel from a colleague who left. What are we on the hook for now?**

Under the shared responsibility model for MCP tunnels on Claude Platform (research preview), your organization owns these duties:

- You answer for all content and traffic that transits the tunnel.
- You comply with applicable third-party acceptable-use policies, including Cloudflare's.
- You follow Anthropic's deployment guidance.
- You secure the tunnel tokens and TLS private keys.
- You manage the server certificate and renew it before it expires.
- You configure OAuth on each Model Context Protocol (MCP) server.
- You restrict network access for the MCP servers and for the proxy, the component in your network that routes requests to them.
- You notify Anthropic if you suspect a breach.

A practical first step is checking the server certificate's expiry date, since renewal is yours.